During code review for a car-dealership chat widget, one Python line draws a question: `if details.fallback_has_prefill_claim:`. The author meant it to decide whether a second model should pick up a refused, half-finished answer.

That test is too strict for fallback credit, the beta feature (header `fallback-credit-2026-07-01`) that bills a retry on another model at cache read prices when it sends the refusal's token. Some cloud platforms can leave the flag out of `stop_details`, and a truthiness check treats a missing flag as a no. The continuation retry should be attempted unless the flag is explicitly `false`:

```python
details = response.stop_details
if details and details.type == "refusal":
    try_continuation = (
        bool(details.fallback_credit_token)
        and details.fallback_has_prefill_claim is not False
    )
```

If the API rejects the continuation with a 400 error, the next step is resending the original request with the token.